**Q: I'd like to run the MongoDB example for Claude Managed Agents, but I don't have a paid Atlas cluster. A free one should do, shouldn't it?**

Yes, an M0 free cluster works. The notebook is `CMA_with_mongodb_atlas.ipynb` in the `managed_agents` directory of anthropics/claude-cookbooks. Besides `ANTHROPIC_API_KEY`, it requires the variable `MONGO_URI`, which must hold a MongoDB Atlas SRV connection string. The notebook covers three ways to connect MongoDB to an agent, four retrieval patterns (vector, full-text, hybrid and graph), and a human-in-the-loop fraud-review agent that uses Atlas as its system of record and audit backbone.